**Keeping demand totals from going negative**

Demand totals in Claude for Manufacturing's consolidated dataset must never come out negative, so the data-consolidate skill inspects the signs on `sales_orders` and fulfilment lines. If one system's lines of a record type are uniformly negative, `qty` gets the absolute value, `qty_verbatim` preserves the signed original, and the figures block states the rule once for that system; this case is flagged `sign_convention`. If positive and negative lines are mixed, the skill leaves every sign alone and withholds a total for that record type until the plant explains the signs; this case is flagged `mixed_sign`.